Every few months, a team lead watches a colleague write a small script for one job, use it once and leave nothing that others can run. Before letting the team spend time in a new AI tool, he wants to know whether the same thing will happen there.

One team's experience comes from Jamf, which manages and secures Apple devices. Nick Benyo, a Software Engineer on its Enterprise AI and Automation team, told Anthropic that anything built in Claude Cowork "is reusable by default." Cowork is the product that lets Claude work with local files and complete tasks autonomously. In Benyo's account, the builder is not writing a one-off script but building a tool that anyone on the team can pick up and run. Jamf's examples include guided workflows for engineers' self-evaluations and for software vendor reviews.